Auction lot descriptions written by sellers pass through an agent that posts them to a catalog service. The developer worries about the service key being inserted into payloads built from text he didn't write.

Claude Managed Agents (beta) stores such a key as an `environment_variable` vault credential, which the agent sees only as a placeholder that is swapped for the secret at egress. When creating the credential, include this in `auth`:

```json
"injection_location": {"header": true}
```

Because the object is present and `body` is left out, `body` becomes `false`, so only request header values receive the secret. That is the narrower setup: most services take an API key from a header, while bodies, often assembled from content the agent handles, are the broader exposure surface. It suits the catalog service provided it reads the key from a header. This credential type isn't yet supported with self-hosted sandboxes.